One data model can succeed as Claude's JSON output and fail with a 400 error as a tool with `strict: true`. A possible reason is a custom keyword:

```json
{ "type": "number", "x-order": 2 }
```

For JSON outputs, the Python and TypeScript helpers relocate `x-order` into `description`. No relocation happens for strict tools or raw schemas, where you delete the keyword yourself. To find what added it, check `json_schema_extra` in Pydantic, `.meta()` in Zod, or `.configure()` in ArkType. Claude 5.5 and earlier models apply some rules differently.